**Q: What does the claims converter in the anthropics/healthcare fraud-detection skill look like, and where does it load the data?**

A: The skill's LOAD-CLAIMS guide has Claude write `ingest/<payer>/ingest.sql` under `~/.claude/data/healthcare/fraud-detection/`, or a `.js` file for X12 and FHIR data. For a SQL database the pattern is:

```sql
INSERT INTO claims SELECT their_col AS claim_id, … FROM src.schema.table
```

CSV and Parquet files use this form:

```sql
CREATE TABLE claims AS SELECT … FROM read_csv('<glob>', …)
```

The target database is `~/.claude/data/healthcare/fraud-detection/data-cache/corpus.duckdb`. The schema file `claims-schema.sql` must be applied to it first, so that the tables exist with the right types.